**400 with `cmek_key_disabled` when fetching a review item. What's wrong with my request?**

That code is about access to your encryption key or storage. When the Claude API's beta Compliance API endpoint `GET /v1/compliance/review/items/{item_id}` returns a 400, it may put a code in `error.details.error_code`. Three of those codes share one meaning, which is that access to your encryption key or your storage bucket was refused:

- `cmek_key_disabled`
- `storage_bucket_unreadable`
- `customer_storage_refusal_unattributed`

If you see any of them, look at your encryption key and storage bucket. A fourth code, `api_key_not_restricted_to_organization`, also arrives with a 400 but concerns how broadly your API key applies, so read the code before deciding where to look.